Yuki, a translator, already has her general preferences saved in Instructions for Claude, the account-wide setting applied to all her conversations. She is about to start a long cookbook translation and worries that setting up anything else means giving up what she has.

She does not have to pick just one. Instructions for Claude, project instructions and skills work independently or in combination. Yuki can keep her account-wide preferences, create a project whose instructions describe the cookbook and apply only to chats inside it, and use a skill to control how translated recipes are formatted and delivered.

Using a single feature on its own is equally valid. A colleague who only wants a consistent format could rely on a skill and leave the other two untouched.